**`listen.public_url` and the private hostname for Claude apps gateway on AWS**

`listen.public_url` in `gateway.yaml` is set to the privately resolvable hostname that Claude Code developers use for Claude apps gateway. In the worked AWS example on ECS Fargate, that hostname is the gateway's internal DNS name, aliased to the internal Application Load Balancer (ALB) in a Route 53 private hosted zone. Use your own name here. The ALB's `*.elb.amazonaws.com` name resolves to private addresses on an internal ALB, but it can't carry your ACM certificate.

```yaml
listen:
  host: 0.0.0.0
  port: 8080
  public_url: https://claude-gateway.internal.example.com
  trusted_proxies: [<your-alb-subnet-cidrs>]
```